**A while back a task I dispatched from Claude Code's agent view started in the wrong project, and I think my mouse caused it. Do I still need to keep the pointer off the list?**

Not on Claude Code v2.1.225 or later. In agent view, the research-preview screen opened with `claude agents`, the dispatch target is the directory where the next dispatched session starts. Before v2.1.225, moving the mouse over a session in another project silently changed that directory, which fits what you saw.

Version 2.1.225 changed it so that, with the list grouped by directory, hovering over a row highlights it and leaves the target alone. Selecting a row with the arrow keys or a click still changes the target, so watch your selection before dispatching.